The admin of a wedding-planning app's Claude organization has twenty minutes before a meeting and wants traces of the app's Claude requests flowing to the team's monitoring tool without writing a script.

OpenTelemetry export can be set up entirely in the Claude Console by adding a destination, which holds the observability platform's OTLP endpoint and credentials. The admin role is required.

1. Open the organization's OpenTelemetry settings page at https://platform.claude.com/settings/opentelemetry.
2. Click **Add destination**.
3. Fill in the fields, including **Provider**, **Span content**, and **Workspaces**. **Name** is optional; a label like "Acme's observability platform" works, or it can be skipped.
4. Click **Add destination** again to save.

Saving opens the destination's page, where **Send test** sends an `anthropic.test` span to confirm delivery.